**Replay: one recovery for three thread errors**

Replay, in message threads (Claude Messages API beta, header `message-threads-2026-08-12`), means sending the full conversation from your own copy in a new request with `"thread": {"type": "create"}`. Its role differs by error. For the 404 `thread_not_found`, replay is the fix. For the 400 `thread_already_continued`, it is the fallback when the latest response `id` never reached you. For the 400 `thread_continue_in_flight`, it is an option you can take instead of waiting for the other request.